**A "too big" counter that misses some cases**

A hardware-store chain's agent rewrites shelf labels with many helper agents. The team counts how often jobs exceed platform limits by watching for a single error type, and files everything else under "outage."

Claude Managed Agents (beta) splits limit failures differently. A workflow run, the execution of a program the agent wrote to run many agents, reports its ending in the `result` of `workflow_run.status_ended`. Two error types matter here:

- `thread_limit_error`: the run went over its limit on the agents that a workflow starts.
- `unknown_error`: the run went over one of the server's other limits on workflows, or the server couldn't continue the run.

Counting `thread_limit_error` measures only the agent limit. Because `unknown_error` covers two different causes, the team should relabel that bucket "server couldn't continue, or another limit" and log the error's `message`, which is safe to log.